**Release template (claim-chart skill)**

The release entry in the claim-chart skill's element templates, in Anthropic's claude-for-legal repository, sets four baseline elements for that affirmative defense. There must be a valid release agreement, it must cover the claims at issue, it is generally supported by consideration, and it must be executed by a party with authority. The qualifier "generally" attaches only to consideration.